**Q: Opus on low effort versus Sonnet on high effort in Claude Code: what's the practical difference? And Fable?**

Lydia Hallie's July 7, 2026 Claude Code article answers by analogy, with effort as the time spent on your task. Opus at low effort is five minutes with an expert experienced in problems like yours. They bring patterns and gotchas that aren't in your codebase, but they only read your code quickly.

Sonnet at high effort is a really good generalist given the whole afternoon. They read everything, run things, double-check, and understand your code thoroughly, with less "I've seen exactly this before" recognition.

Fable, even at low effort, is the specialist who glances at the problem everyone else is stuck on and still spots what no one else would.